Daniel, a consultant, started at a new client two weeks after finishing with another one, using the same laptop account. His new teammates all see a company line in their terminal sessions and get automatic checks on tool calls. He sees neither.

The command to run is `/status` in Claude Code. On a computer that doesn't accept an organization's commands, it says that Claude Code:

```
runs commands only from the organization whose commands ran here first
```

In that state, neither `hooks` nor `statusLine` from the JSON on the Enterprise Admin Console's **Claude Code** page applies. Daniel's laptop has no managed settings, so it accepts the new client's commands in his account only if no other organization's commands ran there in the last 30 days. The earlier client's commands ran there more recently than that.